Someone who switches between running Claude Code in a terminal, in VS Code, and in local sessions of the desktop app on the same computer doesn't have to install a plugin three times. Those surfaces share their settings files, so an install made in any one of them reaches the other two, provided it was made for your user across all projects. That install option is named user scope.